**Close reading: the refusal note for Claude Opus 5.6, sentence by sentence**

An application on the Claude API can continue a conversation after a safety classifier stops Claude Opus 5.6 (`stop_reason: "refusal"`). Told about the stop, the model might say it was a mistake. Anthropic's note, sent in a `user` message, reduces such remarks. Here it is in full, in order.

1. *"Your response above was stopped by a safety classifier — this is not a tool or API error."* This names the cause.
2. *"The rest of it was withheld, and tool calls in it that had not finished did not run."* The message structure matches this claim. After a stopped response that the application kept, the new `user` message starts with one error `tool_result` block for each call that didn't run.
3. *"Do not produce that content again, even reworded."* This rules out a second attempt.
4. *"Assume the stop was right."* This addresses the arguing.
5. *"Tell the person that an automated safety check stopped the response and don't guess why it happened."* The user gets a plain account without speculation.

An application that kept nothing of the stopped response places the note differently. It appends the note as a `text` block to the end of its last `user` message.

The note has limits. Anthropic's testing found less arguing from Claude Opus 5.6, along with a higher chance that remaining parts of the stopped request go unfinished. The note also doesn't prevent repeat refusals: as long as the refused request remains in the conversation, another refusal is possible until the context is reset. Separately, the application can retry the refused request on a different model as a fallback.